**Allow for your organization**, when turned back on for Inference hooks in a Claude Enterprise organization, does two things at once. It clears a tripped circuit breaker, the safeguard that stops enforcement after sustained failures of your AI security server. It also forces **Enforce verdicts** off, even if enforcement was on before. As a result, no prompt, tool call or file is inspected yet. Inspection resumes only after you open the Inference hooks settings page in claude.ai and turn **Enforce verdicts** on.